Open Source VC is the library through which the venture capital firm Airtree published its internal Claude Cowork onboarding course, so that any team could use it. Partner Jackie Vullinghs said Open Source VC "is built on a simple idea: anything that helps founders shortcut company-building firsts is worth sharing openly."